**`sevt_` or `toolu_`: which ID goes in a Claude Managed Agents tool confirmation?**

Use the `sevt_...` one. Despite its name, the `tool_use_id` field of a `user.tool_confirmation` event takes an event ID, specifically the ID of the event that triggered the pause. Depending on the kind of tool, that is an `agent.tool_use` event, an `agent.mcp_tool_use` event or an `agent.custom_tool_use` event. A `toolu_` ID does not belong in this field.

```json
{ "type": "user.tool_confirmation", "tool_use_id": "sevt_def456", "result": "deny", "deny_message": "Read .env.example instead" }
```

The rule is the same for allowing and denying, and for pauses caused by either the `always_ask` policy or the `auto` policy.